How long a new team member takes to get a first pull request merged, read from PR history, serves as a lagging indicator in Anthropic's AI-native SDLC playbook. It is paired with an earlier, leading signal: the frequency with which Claude repeats a mistake that its written project instructions ought to have caught, with git history tracking the corrections made. Together the two numbers are how the playbook measures CLAUDE.md, the shared context file that Claude Code reads when a session begins.